A job-interview practice app has a fixed toolkit, and the scoring tool should stay hidden until the mock interview ends. The developer's first version rebuilds the tool list at that point, which on models with preserved thinking can invalidate Claude's earlier reasoning and bring a 400 error.

Because every tool is known up front, the first request declares them all, with `defer_loading: true` on the ones for later and at least one left non-deferred. A deferred tool stays out of Claude's context until a message refers to it. When the interview ends, the app appends a system message after the newest user message:

```json
{
  "role": "system",
  "content": [
    {
      "type": "tool_addition",
      "tool": { "type": "tool_reference", "name": "score_answers" }
    }
  ]
}
```

Withdrawing a tool works the same way, by naming it in a `tool_removal` block. The request needs the beta header `inline-tools-2026-09-15` or `mid-conversation-tool-changes-2026-07-01`, and the message stays in place afterward.